An account director at a PR firm finds comments on a pitch design from colleagues he does not remember inviting. The administrator checks the list of individual access grants and sees nothing new.

The change may have been to the link. In the Compliance API feed, the `design_project_sharing_updated` activity (object `DesignProjectSharingUpdated`) records changes to a Claude Design project's link-sharing settings: who the link works for, and what people opening the project through it may do. The `new_link_permission` field gives the permission after the change: "view", "comment", or "edit". Access granted to individual members is reported separately, in `design_project_member_added`, so she should request both types:

```http
GET /v1/compliance/activities?activity_types[]=design_project_sharing_updated&activity_types[]=design_project_member_added
```

A sharing record for the pitch project with `new_link_permission` set to "comment" would be the lead to follow.